**Is `z.record()` fine for a fixed set of weekday keys?**

*TypeScript SDK, Claude structured outputs. Opening hours are keyed Monday to Sunday, and a record felt tidier than seven fields. Our Python service uses a `dict` for the same thing.*

Both will come back empty. A record or dictionary type lists no keys, so the TypeScript SDK sends a `z.record()` field as an object with empty `properties`, and the Python SDK does the same with a `dict` field. The API accepts that object, but Claude can only return `{}` for it.

Since you know all seven keys, spell them out. Use `z.object()` with one field per day in TypeScript, and a nested Pydantic model with one field per day in Python.